A QA team has an agent that clicks through a desktop accounting program to check each release. The agent worked on Claude Haiku 4.5, but after the move to Claude Haiku 5.5, every request that includes its screen-control tool fails.

The agent declares the computer use tool version `computer_20250124`, and Claude Haiku 5.5 returns an error for that version. This is a breaking change. The replacement is `computer_toolset_20260801`. Teams that run Claude Haiku 5.5 on Amazon Bedrock have a second choice there, because `computer_20251124` also works on that platform.

The team also tests a web version of the product. The browser use tool is new in Claude Haiku 5.5 relative to Claude Haiku 4.5, and its arrival requires no change to existing code.